**Outputs of the journal-entry skill**

The `journal-entry` skill in Anthropic's finance plugin ends its workflow by telling Claude to provide five things. They are the formatted journal entry, the supporting calculations, a comparison to the prior period entry of the same type (if available), any items flagged for review or follow-up, and instructions for posting. The posting instructions cover manual entry or an upload format for the user's ERP (enterprise resource planning system).